**We replaced a leaked key on self-hosted Claude Managed Agents. Could an attacker still be listening to events, and what closes that off?**

Possibly, yes. An event stream that a leaked key or a worker token opened can stay open after revocation, until you restart the servers. Streams opened with a single sign-on token behave differently: such a stream ends a minute after the token expires. Before you restart anything, find out whether the server has a database, because a restart erases a server that has none. That's the choice to weigh on such a server: leaving a leaked key's streams possibly open, or closing them with a restart that wipes the server.